**Q: I have to explain skills and MCP to people who don't write code. Does Anthropic have a simple analogy I could borrow?**

Anthropic's article "Extending Claude's capabilities with skills and MCP servers" uses a hardware store. A customer wants to fix a broken cabinet, and the store stocks wood glue, clamps and replacement hinges, but knowing what to buy and how to use it is a different problem. The Model Context Protocol (MCP), which gives Claude access to external systems, is like having access to the aisles. A skill is like the helpful employee who walks the customer through the repair, points to the right supplies and shows proper technique. According to the article, Claude has to guess what the user wants when it lacks a skill's context, and with a skill it can follow the user's playbook.